Researching a security or keeping an eye on its price through Claude is served by five tools. Quotes, charts and news are covered by `get_security_quote`, `get_security_chart` and `get_security_news`, while watchlists and alerts are covered by `add_watchlist_item` and `create_price_alert`. These tools are part of the Scalable Capital plugin for Claude on claude.com, whose listing notes that Scalable Capital does not provide investment advice.